OAuth on each MCP server is one of three independent security layers in an MCP tunnel on Claude Platform (research preview). Its target is a specific risk: traffic that is already authenticated to the tunnel using Model Context Protocol (MCP) tools without authorization. The other two layers cover different ground. Outer mTLS keeps unauthorized clients from reaching the tunnel, and inner TLS keeps intermediaries from inspecting payloads. Configuring OAuth on each server is your organization's responsibility.